**`helpers` dict and `hub.new_name()` in dynamic spawn**

`helpers` maps each spawned helper's name to its `asyncio.Task` in the Claude Cookbook's async subagents pattern (Anthropic Python SDK). Names come from `hub.new_name()` on the shared message hub: helper1, helper2 and so on. Each task runs `run_agent`, the recipe's tool-use loop.

```python
h = hub.new_name()
helpers[h] = asyncio.create_task(
    run_agent(
        hub,
        h,
        system=f"You are {h}, a helper.",
        first_user_turn=f"{base}\n\n{suffix}".strip(),
        tools=[SLEEP, *BASE_TOOLS],
        extra_dispatch={"sleep": dispatch_sleep},
    )
)
```

`base` and `suffix` are the shared and per-helper instructions. `SLEEP` defines the `sleep` tool, `dispatch_sleep` handles it, and `BASE_TOOLS` holds `send_message` and `wait_for_message`. No subagent-management tools are included.